# Recipe: raise effort for the hard question a user just asked (Python SDK)

**Goal.** A conversation on Claude Opus 5.6 has run at `low` effort, and the newest question deserves `high`. Per-message effort, a Claude API beta, changes the level through an effort-only `system` message.

**Method.** Place that message directly after the `user` turn with new input, and Claude's reply to that same turn uses the new level. Call `client.beta.messages.create`, name the beta in `betas`, and keep the top-level `output_config` as it was.

```python
client = anthropic.Anthropic()

response = client.beta.messages.create(
    model="claude-opus-5-6",
    max_tokens=4096,
    output_config={"effort": "low"},
    messages=[
        {"role": "user", "content": "Name a sorting algorithm."},
        {"role": "assistant", "content": "Merge sort."},
        {"role": "user", "content": "Prove its worst-case running time."},
        {"role": "system", "content": [], "output_config": {"effort": "high"}},
    ],
    betas=["mid-conversation-output-config-2026-07-01"],
)
```

**Afterward.** The `high` level carries on into later turns until another message changes it. Resend the `system` message at the same position on every later request. On models with preserved thinking, the thinking blocks after it are invalidated if it is moved, removed or inserted at an earlier point, and `prefix_mismatch_behavior` governs what the API does with those blocks. A further change is made by adding a new message after everything already sent.

**If it fails.** Without the beta header, this request gets a 400 error reading `messages.3.output_config: Extra inputs are not permitted`, where 3 is the index of the `system` message in `messages`. The Amazon Bedrock InvokeModel API (`bedrock-runtime`) takes the beta value in the `anthropic_beta` array of the request body instead of the header.